Keeping the cost of a failed run in the Claude Agent SDK depends on the order of events: the error result arrives in the stream first, and the exception follows. An app that reads cost inside the loop and guards the loop with try/except (Python) or try/catch (TypeScript) has the figure before the exception lands. If the connection or process fails, there is no result message to read. This ordering is how a single-shot `query()` call behaves.

```python
try:
    async for message in query(prompt="Summarize this project"):
        if isinstance(message, ResultMessage):
            print(f"Running total: ${message.total_cost_usd or 0}")
except Exception as error:
    print(f"Session ended with an error: {error}")
```